To move grades 3–5 students from simple observations to mechanistic explanations, a teacher can choose the order in which their responses are heard. Students first think, write, pair up and share, and whole-class talk follows. Along the way the teacher steers openly toward the lesson's crosscutting concept, or CCC, for example by asking what a pattern in the data says about cause and effect. In the science reference of the `k12-lesson-plan-creation` skill, from Anthropic's k12-teacher-skills repository, this phase is the Sensemaking Discussion.